A release manager checks the ticket each morning to see what stands between his team and shipping. After legal review, a short comment appears with tasks but no explanations, and he wonders whether something was cut off.

Nothing is missing. The launch-review skill in the product-legal plugin, from Anthropic's claude-for-legal repository, limits its redacted tracker comment to four things: the launch status (green, yellow or red), the conditions as bulleted instructions to the PM or engineering, a deadline per condition and an owner per condition. One line of its example reads:

```markdown
- [ ] Remove "most accurate on the market" copy from homepage draft — Owner: [Marketing] — Due: [date]
```

The block carries no work-product or privilege header, risk rationale, internal legal discussion, regulatory citations or escalation notes. The full analysis lives in the privileged memo, since posting that to a widely shared ticket may waive privilege.